Rafael set up an approved list of plugin repositories for his nonprofit's Claude Team organization. A week later, volunteers were still browsing Anthropic's catalog and uploading plugin files, and he suspected the list was broken.

It is working as designed. In claude.ai, an organization's marketplace allowlist and blocklist don't check Anthropic-built marketplaces (those under **Browse Anthropic sources**) or uploaded plugins. Each has a separate control in **Organization settings** on Team and Enterprise plans.

For an Anthropic source, Rafael opens **Marketplaces**, opens the menu on the catalog's row, selects **Remove from organization**, and confirms with **Remove**. For uploads, he opens **Policy** and turns off **User-created skills** or **Members can create plugins**, whichever his layout shows. That switch reaches beyond uploads: it also takes the other plugin options out of members' **Add** menu.